**The browser use tool's agent loop**

The browser use tool (`browser_toolset_20260801`) on the Claude API is a client toolset that operates as an agent loop inside your own application. A supported model such as `claude-opus-5-6` returns calls to member tools, the individual browser actions like `navigate` or `read_page`. Your executor, the code that drives the browser, carries out those calls. The application then sends the results back, and the cycle repeats until Claude replies to the user in text. Anthropic runs none of the browser actions.